**Q: I'm building an MCP host, and my plan is to treat `skills/list` as the full catalog and reject any skill that isn't in it. That's safe, right?**

That design would break the rules of the MCP Skills extension (`io.modelcontextprotocol/skills`). A server MAY return an empty or partial listing from `skills/list`, so absence from the list says nothing about whether a skill exists. What the server MUST do is respond to `skills/get`, the lookup by URI, for every skill it serves.

On your side, a host MUST support loading a skill by URI, and that includes skills that never show up in a listing. When you are handed a URI such as `skill://code-review/SKILL.md` that you haven't seen listed, call `skills/get` on the server.